PowerShell reads a bare `@completion` as a variable and removes it from the command line, so the argument never reaches the program. This matters when setting up shell completion for the Claude API's `ant` CLI from Anthropic, which supports zsh, bash, fish and PowerShell. Single quotes protect the word, giving the general form `ant '@completion' {zsh|bash|fish|pwsh}`. For PowerShell the command is:

```sh
ant '@completion' pwsh
```